A founder at a four-person startup wants help with alerts tonight, but nobody has linked any of the company's tools to @Claude in Slack. She wonders whether she has to wait for an admin first.

She doesn't. The `claude-tag-oncall` plugin, in Anthropic's `anthropics/claude-tag-plugins` repository on GitHub, requires no connected tools to start. Without connections, its skills ask the people present for pastes and links. If her alerts already post into Slack, Claude works from those posts directly, so she can reply in an alert's thread with "@Claude is this alert real?" and supply whatever is requested.

Starting without connections has a cost. The plugin's README calls a monitoring connector "extremely important, not a nice-to-have", because without one there is no live metric access at all.